**Preview hangs forever after an interrupt**

*I use `event_deltas[]` on the Managed Agents thread stream on Amazon Bedrock and close my preview when the final event shows up. After an interrupt, it never does. What am I supposed to wait for?*

Wait for `span.model_request_end` too. The `event_deltas[]` parameter on `GET /anthropic/v1/sessions/{session_id}/threads/{thread_id}/stream` (Managed Agents beta) sends previews of events in progress, and normally the final event follows with the complete content. A model request that ends early, because of an error or an interrupt, produces no final event. In that case the request's terminal `span.model_request_end` event closes the preview. Your client should therefore end an open preview on either signal: the final event, or `span.model_request_end`.